**I'm in BD and new to self-serve NDA triage with the commercial-legal plugin. I assumed it only looks at confidentiality terms and would skip something like a no-poaching clause. True?**

No, restrictive covenants are one of its checks. The nda-review skill in Anthropic's claude-for-legal repository tells Claude to look for employee and customer non-solicits, non-competes, exclusivity, and any restriction on who else the receiving party can engage with. A clause against soliciting employees is on that list. Whatever turns up is assessed against the team's playbook in `~/.claude/plugins/config/claude-for-legal/commercial-legal/CLAUDE.md`. If the playbook is silent, Claude is to ask, and the skill gives the reason: restrictive covenants are jurisdiction-sensitive and the team's posture matters.